`/powerup` is a Claude Code command that provides interactive lessons, and the lessons come with animated demos. You run it in the terminal. It sits alongside another way of learning the tool, which is asking Claude questions about its own features and limitations.

```text
/powerup
```